**I typed a correction in my Claude Code project's main chat, assuming every running thread sees it. The thread fixing my login bug didn't react. Why?**

Messages in the project conversation aren't broadcast to all threads, the separate sessions that run each task. A follow-up there reaches a given thread only when Claude matches the follow-up to that thread.

For direct delivery, write in the thread's own message box, because a message there goes straight to that thread. Click the login-bug thread in the conversation, or its row in the **Threads** tab, to open it in the Overview pane, then type your correction in its box. This is how Projects work in the public beta on Pro, Max, Ultra, Team, and Enterprise plans.